**Q: I planned to allowlist senders by `origin.from` in my TypeScript Agent SDK app. One message came in with `from: "unknown"`, though. Is `from` safe to rely on?**

For a cross-session peer (another of your Claude Code sessions), no. On a `peer` origin, `from` holds a teammate's name, a subagent's name or agent ID, or a cross-session peer's sender address. A cross-session sender authors that value itself, and any process running as the same user can forge it. Identify the sender with `verifiedPeerPid` (Claude Code v2.1.216 or later) instead. That field is provenance rather than an authentication token, and a cross-session message without it should be treated as unverified.

The value `"unknown"` is what a one-way cross-machine message carries, because its sender has no reply address.